A genealogy service runs a Claude API agent that traces family trees over several weeks, and its developer lists three complaints. Old archive lookups clutter the transcript. Some sittings run close to the context window limit. Findings from last week are gone when the customer returns. Which single feature fixes all this?

None does alone, since the complaints fall into different categories:

- **Context editing** works within a session and prunes stale turns, clearing old tool results and completed thinking. It answers the clutter.
- **Compaction** also works within a session. It summarizes earlier context when the conversation is near the limit, which answers the long sittings.
- **Memory** provides cross-session persistence through files that Claude reads and writes in a memory directory. It answers the lost findings.

Many long-running agents use all three together, and the genealogy agent has a reason for each.